**Q: When does it make sense to use Rippit rather than just asking Claude directly?**

The test given in Rippit's marketplace listing is the amount of data a question requires. Rippit, a plugin that gives Claude a data platform, is meant for questions that need more data than Claude can read on its own. The listing illustrates this with "every account, every conversation, every record across your tools." So a question whose answer depends on looking at all of a company's accounts, or all of its customer conversations, is the intended case. Only a handful of records fit in a conversation, whereas Rippit applies a task that Claude describes to each record in the dataset.